A data journalist's agent, built on Claude Managed Agents, queries a campaign-spending database and sometimes gets back 400,000 characters of rows. The developer is about to write a wrapper that cuts every result short, although that would throw away rows the story may need.

The platform handles oversized results itself. Beginning May 19, 2026, Claude Managed Agents automatically spilled large outputs to a file in the sandbox when they exceeded 100k characters, about 25k tokens. This applied to outputs from `agent_toolset` tools and from MCP tools. In place of the whole result, the model received a truncated preview along with the file path, and it could read the full content from there. A 400,000-character result is well over the threshold, so the rows land in a sandbox file where the agent can still reach all of them.